**`restored_from_memory_version_id` and `memory_version_id`**

`restored_from_memory_version_id` and `memory_version_id` are two different version fields on the `claude_security_knowledge_document_version_restored` activity in the Claude Compliance API (`GET /v1/compliance/activities`). The activity covers the restore of a knowledge document in a Claude Security scan project. `restored_from_memory_version_id` is the earlier version whose text was written back. `memory_version_id` is the new version that the restore produced, and it is optional: in the rare case that no version identifier is available, it is absent. Both hold values like "memver_...".